**Turning an `httpx` response into an image for Claude in Python**

Downloaded bytes must become a base64 string, and their MIME type must be stated, before a custom tool can hand a picture to Claude. Given a `response` fetched through `httpx.AsyncClient`, the expression `base64.b64encode(response.content).decode("ascii")` produces the string, and `response.headers.get("content-type", "image/png")` supplies the type, defaulting to PNG if the header is absent. A Python Claude Agent SDK `@tool` handler places both in an image block:

```python
return {
    "content": [
        {
            "type": "image",
            "data": base64.b64encode(response.content).decode("ascii"),
            "mimeType": response.headers.get("content-type", "image/png"),
        }
    ]
}
```